Integration architecture, governance and evaluation at the scale of large enterprises are the subjects of the advanced credential in Anthropic's Claude Certification Program, which is called Claude Certified Architect: Professional. Solution architects whose work is designing and building agent systems with Claude are served by a different, foundation-level credential, Claude Certified Architect: Foundations.